**A teammate mentioned "ZDR" while we were looking at Claude's token counting feature. What does that stand for, and does it apply?**

ZDR is short for zero data retention. Token counting on Claude Platform, the feature that reports how many input tokens a message holds before you send it to Claude, is eligible for ZDR. The eligibility carries an exception: restrictions apply to Covered Models. It is therefore inaccurate to say that token counting is ZDR-eligible without conditions for every model. Before relying on it, check whether the model named in your `messages/count_tokens` request is one of the Covered Models and what restrictions go with it.